"Claude Code" and "Claude Cowork" are off limits as names for partners integrating Claude Managed Agents (beta). Adding the word "Agent" does not change that: "Claude Code Agent" and "Claude Cowork Agent" are disallowed too. A partner that wants to reference Claude can use "Claude Agent", "Claude" within a menu already labeled "Agents", or "{YourAgentName} Powered by Claude" if it has an existing agent name.